**We add an `anthropic-beta` header on some turns only. Headers aren't part of the prompt, so cache diagnostics ignores them, correct?**

That's mistaken: the set of active `anthropic-beta` headers counts as prompt-affecting. Cache diagnostics, which compares consecutive Claude API requests to explain prompt cache misses, has no `*_changed` type for it. When `model`, `system` and `tools` match but that header set differs, `cache_miss_reason.type` comes back as `unavailable`.

Five request parameters behave the same way: `tool_choice`, `thinking`, `context_management`, `output_config` and `output_format`. A difference in any of them also yields `unavailable`, and the request is still processed normally. Choose these values and your beta headers when a cached conversation starts, and leave them constant until it ends.